**Keeping a cached MCP prompt list within one authorization context**

Two access tokens need two separate caches when a Model Context Protocol (MCP) server limits its `prompts/list` result to a single authorization context. Under specification 2026-07-28, reuse of the cached response is allowed (MAY) inside that one context only, and sharing a cache across contexts is forbidden (MUST NOT). A server asks for this treatment by giving the `cacheScope` field the value `"private"`.

```json
{
  "resultType": "complete",
  "prompts": [{ "name": "code_review" }],
  "ttlMs": 600000,
  "cacheScope": "private"
}
```